A developer who wanted the nucleus sampling default that Claude's Messages API used before May 22, 2025 could get it back by sending 0.999. Anthropic had set the new default to 0.99 for all models on that date, aiming for higher answer quality and fewer tool errors. With extended thinking enabled, values from 0.95 to 1 became settable in the same update. The parameter behind all of these numbers is `top_p`.